Before a charity conference, volunteer organizer Hana has to tell her committee what help she can get with the attendee app. One member asks whether the tool she found only makes new apps or also handles what comes afterward.

The tool is Jotform App Builder, a connector for building and managing no-code apps in Claude. Its Claude marketplace listing groups its uses into four kinds of task:

1. Creating apps with natural language
2. Customizing existing apps
3. Managing users, data and workflows
4. Configuring and publishing apps

Only the first is about starting something new, so Hana can answer that three of the four go beyond creation. For the fourth, the listing gives a prompt close to her case: "Update my 'Event App' with attendee registration, payment collection, and event resources, then get it ready to share".